The `cold-start-interview` skill of the litigation-legal plugin (Anthropic's anthropics/claude-for-legal repository) includes a cold-start check that reads the practice profile CLAUDE.md and acts on its state. A missing file starts the interview. A file containing `<!-- SETUP PAUSED AT: -->` prompts an offer to resume from that section. A file with `[PLACEHOLDER]` markers and no pause comment prompts an offer to start fresh or to resume where the placeholders begin. A fully populated file counts as already configured, and it is not overwritten unless `--redo` is given or the user is asked first.